# Design note: making permission settings hold in Claude Desktop on 3P

**Context.** Claude Desktop on 3P is the desktop app running on a third-party inference provider instead of Claude Enterprise. Admins own the device configuration, including how often Claude asks before acting.

**Choosing the modes.** Permission modes should be agreed with the security team before rollout. Three items need a decision: Auto mode, bypass permissions mode, and the tools that always ask. Prompting for everything looks like the cautious choice, but users who must approve each action may begin approving without reading. The better question is which actions warrant a prompt.

**The default.** New Code sessions normally open in Auto mode unless an admin turns it off. Code keeps offering Auto mode until `autoModeEnabled` is set to `false`, so leaving that key unset means users get it.

**Timing and delivery.** Any setting users shouldn't change has to be in place before the first sign-in. It must come from the Enterprise Admin Console, an MDM profile, or a bootstrap server. The local configuration file is the wrong channel, because users can edit it.

**Enforcement with the console.** The console by itself does not keep a device on the organization's settings. Enforcement requires `forceLoginOrgUUID`, deployed in a machine-level managed profile. That key restricts the organizations a user can sign in to in Claude Desktop, which has a consequence during the overlap period when Claude Enterprise and Claude Desktop on 3P both run. Its value should include the Enterprise Admin Console organization and every other organization that users still need during that time.

**Verification.** Once the settings are delivered, an admin checks on a test device which of them a user can still change.